**Ending live transcription in a Windows Zoom meeting app**

Shutting off automatic speech-to-text takes a single call on the caption controller in the Zoom Meeting SDK for Windows. A return value of `SDKERR_SUCCESS` signals that it worked, and on that value the Zoom plugin's captions example (anthropics/knowledge-work-plugins) prints "Live transcription stopped". The counterpart that begins the service is `StartLiveTranscription()`; the method that ends it is `IClosedCaptionController::StopLiveTranscription()`.

```cpp
SDKError err = g_captionController->StopLiveTranscription();
if (err == SDKERR_SUCCESS) {
    std::cout << "Live transcription stopped" << std::endl;
}
```